# The `sources` attribute of `anthropic_beta_claude_tag_slack_channel`

The Anthropic Terraform provider, which is in public beta, manages an Anthropic organization and its Claude Managed Agents resources as code. One of its resources, `anthropic_beta_claude_tag_slack_channel`, represents a Slack channel set up for Claude Tag. That resource has an attribute named `sources`, which is divided by setting. Among its nested schemas are `sources.instructions`, `sources.model`, `sources.reply_mode` and `sources.guest_policy`. Every attribute listed in these schemas is marked read-only.

Three of them, `sources.instructions`, `sources.model` and `sources.reply_mode`, share one layout. Each has the same six read-only nested attributes:

1. `default`
2. `slack_channel`
3. `slack_default`
4. `slack_grid_channel`
5. `slack_parent_channel`
6. `slack_workspace`

Because the names repeat, someone who has learned the six blocks under `sources.model` already knows the six under `sources.instructions` and `sources.reply_mode`.

The blocks differ in what they hold. Under `sources.instructions` and `sources.model`, the provider's documentation gives the `default` block and the `slack_default` block a heading each but lists no nested attributes for them. The `slack_channel` block in those same two schemas does have content: a single read-only string called `slack_channel_id`. That string is the channel's identifier, and it begins with `slch_`. Written as full paths, the two places to find it are:

```text
sources.instructions.slack_channel.slack_channel_id
sources.model.slack_channel.slack_channel_id
```

As beta pre-release software, the provider may have breaking changes that require updates to a configuration.